**Image limits in the Claude API and claude.ai as of July 2024**

The Claude API accepted up to 20 images in a single request at the time of the Claude Cookbook guide "Retrieval augmented generation", published July 2, 2024 and written for older Claude 3 models. The claude.ai interface had a lower ceiling of 5 images per turn. The two limits were counted in different units: per request for the API and per turn for claude.ai.